# The `pricing` block in a Claude apps gateway

A Claude apps gateway is configured by one YAML file, conventionally `gateway.yaml`. Its spend meter, the component that counts what developers' requests cost, charges USD list price by default. An organization with contracted rates adds the optional `pricing` block to tell the meter what to charge instead, so that spend caps and the `/effective` endpoint reflect those rates. The figures remain in USD, and they are still an estimate.

Two conditions come first. The gateway server needs Claude Code v2.1.227 or later, because older versions don't recognize the key and reject it at boot. The file also needs an `admin:` block, or, from v2.1.268, a `managed:` block holding at least one policy.

Both fields of the block are optional:

- `overrides` lists rows of `{upstream, model, input, output, cache_read, cache_write_5m, cache_write_1h}`. Rates are USD per million tokens, each greater than 0 and no higher than 10000.
- `multiplier` scales every metered amount, whether the amount came from list price or from an override row. It defaults to `1`, must be greater than 0 and at most 10, and acts as a markup above 1.

An upstream is a configured destination for inference. The following configuration gives Sonnet 4.6 its own rates on an upstream named `bedrock-eu`, and then meters everything at 85%:

```yaml
pricing:
  multiplier: 0.85
  overrides:
    - upstream: bedrock-eu
      model: claude-sonnet-4-6
      input: 3.30
      output: 16.50
      cache_read: 0.33
      cache_write: 4.125
```

Here the legacy `cache_write` key stands in for both cache write rates. Sonnet 4.6 traffic on `bedrock-eu` is billed at 85% of the row's rates, while a model with no row is billed at 85% of list price.